Devon has just taken over as workspace administrator at a publishing house. His predecessor left no notes on which integrations were added for staff who use Claude, or on what editors can do with them compared with interns.

Three read endpoints in the beta Claude API cover the organization's Connectors:

```
GET /v1/organizations/connectors
GET /v1/organizations/connectors/{connector_id}
GET /v1/organizations/connectors/{connector_id}/rbac_roles
```

The first lists the organization's Connectors with the most recently added first, so Devon sees the newest additions at the top. The second retrieves one Connector by its ID. The third answers his question about editors and interns. An RBAC Role grants permissions, and this endpoint lists what each of the organization's RBAC Roles grants for that one Connector. Devon calls it once for each `connector_id` that he wants to review.